**I'm new to this. I set up our runner with Anthropic handling git and connected my GitHub account. Does that cover my whole team?**

It covers only the sessions you create. On a Claude Code self-hosted runner that uses the Anthropic git proxy (Anthropic-managed git), a user's session clones, fetches and pushes through Anthropic with the GitHub OAuth token stored for the person who created that session.

Each person who creates user sessions with a repository therefore has to connect their own GitHub account. Without their own connection, those sessions don't start. Ask your teammates to connect GitHub before they dispatch work to the environment. Self-hosted environments are in public beta on Team and Enterprise plans.